Now that his dice tool draws pictures, Arjun is tempted to delete the old sentence it returned. His other idea was the opposite: keep only the sentence and have the page pick the numbers out of it with a regular expression.

The MCP Apps quickstart for Claude takes neither route. An MCP App is interactive UI that an MCP server renders inside a Claude conversation, and the quickstart's JavaScript `roll_dice` tool returns two fields, each with its own reader:

```js
return {
  content: [{ type: 'text', text: `Rolled ${count}d${sides}: [${rolls.join(', ')}] total=${total}` }],
  structuredContent: { sides, count, rolls, total },
};
```

The UI reads `structuredContent` to draw itself, using `rolls` for the individual dice and `count`, `sides` and `total` for the summary line. The `content` text stays for hosts that don't render UI. Arjun keeps the sentence for those text-only hosts and gives his page the object.